Style rules for writing are followed closely by Claude Fable 5.2. A rigid limit such as "one instruction per sentence, in 20 words or fewer" can therefore leave its prose choppy. Anthropic suggests a "Communicating clearly" system prompt block that asks for self-contained, plain final reports, and the order of changes matters: first remove the style rules that are no longer needed, then add that block.